# From request to record: the life of a structured output on Claude Sonnet 5.6

A structured output is a JSON response that the Claude API shapes to a schema supplied with the request. On Claude Sonnet 5.6, it passes through four stages before an application can store it, and each stage asks something of the client. Start by moving to the latest version of your SDK.

**Schema compilation.** The API compiles the JSON output schema, and it can return a 429 or 529 error when it does. Both should be retried.

**Generation.** Claude Sonnet 5.6 can use more output tokens than appear in the returned content. Size `max_tokens` at about two times the output you anticipate, counting thinking. The same sizing applies to strict tool use, where a tool is marked `strict: true`.

**Stopping.** The stop reason is the first thing to read, because it decides whether the content may be used at all:

- At `end_turn`, a JSON output can be used.
- At `tool_use`, tool calls can be run.
- At `schema_enforcement_failed`, the response didn't match the schema. Throw it away and try again, with a cap on attempts.

The third case is rare. Code written for Claude Sonnet 5.5, earlier Sonnet models, Claude Haiku 5.5 or Claude Haiku 4.5 has never seen it, since those models don't return it. Amazon Bedrock reports the mismatch as an error in place of the stop reason.

**Parsing.** A response can hold more than one `text` block, and an earlier block may contain JSON that was never finished, so the last `text` block is the one to read. Fields might arrive in an order that differs from the schema, which makes lookup by key the correct method. In the Python and TypeScript SDKs, `client.messages.parse()` can raise a JSON error, and the caller should catch it.